The Usage and Cost pages of the Claude Console each changed in mid-2025. On May 22, 2025, the Usage page gained minute and hour level granularity along with 429 error rates. On June 23, 2025, users with the Developer role were given access to the Cost page. Before that date, the Developer role allowed access to the Usage page but not to the Cost page.